Two separate questions come up when Claude works with functions. The first is about the act itself, Claude calling a function to accomplish a task, and that is tool use. The second is about who supplies the function, and one answer is that someone else has already implemented it in a server the developer connects to. That second matter is the Model Context Protocol (MCP). People commonly treat the two as the same thing, but they are distinct and complement each other.